`isinstance(message["content"], str)` is the test that keeps tool use blocks off the screen in the Python Streamlit interface of Anthropic's Claude support chatbot example. Tool use and tool result turns store a list of blocks as their content, so they fail the test.

```python
for message in st.session_state.messages[2:]:
    # ignore tool use blocks
    if isinstance(message["content"], str):
        with st.chat_message(message["role"]):
            st.markdown(message["content"])
```

The `[2:]` slice drops the two seed messages, which are the task instructions and the assistant's acknowledgment.